**Q: In the Claude Code Base Action, I assume I can load an MCP config and list allowed tools in the same step. Is that right, and how do I name a tool from my server?**

Yes, `--mcp-config` and `--allowedTools` can sit together in the `claude_args` input. A tool from an MCP server is named `mcp__<server-name>__<tool>`, with double underscores as separators. The action's README shows this combination:

```yaml
- name: Run Claude Code with MCP and custom tools
  uses: anthropics/claude-code-base-action@beta
  with:
    prompt: "Access the custom MCP server and use its tools"
    claude_args: |
      --mcp-config "mcp-config.json"
      --allowedTools "Bash(git:*),Read,mcp__server-name__custom_tool"
    anthropic_api_key: ${{ secrets.ANTHROPIC_API_KEY }}
```

Here `mcp__server-name__custom_tool` allows the tool `custom_tool` from the server `server-name`, alongside `Bash(git:*)` and `Read`.